**Questions and answers: Hebbia, its customers and Claude Fable 5**

**What is Hebbia, and who uses it?**
Hebbia is an AI platform for institutional finance that provides research and diligence software to financial professionals. It serves tier-1 investment banks, law firms and more than a third of the top 50 asset managers, according to a "Working at the frontier" article that claude.com published on July 13, 2026.

**How did Claude Fable 5 do in Hebbia's testing?**
It delivered the biggest accuracy gain that Hebbia's research team had recorded. Researcher Joe Renner ran it through a question-answering test over financial documents and a test on Hebbia's agent system, and it cleared both by the widest margin he had measured.

**What happened on the agent test?**
Claude Fable 5 kept track of complex queries that prior models kept dropping. When a request had several parts, the model held all of them at once, answered each one, and cited every answer back to its source.

**How does Hebbia account for the gains?**
Founding product manager Divya Mehta pointed to two fundamental qualities: finding the right information in a dense data set, and then synthesizing it correctly. In her view these have massive impact on finance and research workflows.

**What do customers ask about?**
Mehta said in July 2026 that two or three years earlier the questions were defensive ones about hallucinations and whether the math was right. She described the newer ones like this: "how can I automate more of my workflow? How do I sequence more steps together? How can I generate ten, fifteen, twenty slide decks in one click with high fidelity and consistency?"

**Why does speed matter to these firms?**
"Compressing the deal lifecycle has a massive impact on a firm's ability to compete for those investments," Mehta said.